A weather consultant's app calls a mapping tool on an MCP (Model Context Protocol) server, and the tool returns a radar picture with a caption. When the developer rebuilds the conversation for the next request, he keeps the caption and throws the picture away, assuming that tool results can only hold words.

The Claude beta Messages API does not force that loss. The `content` of an `mcp_tool_result` block is either a plain string or an array that holds text blocks and image blocks. The image block is meant for an image from an MCP tool's result that is sent back from an earlier response. It has `type: "image"` and a base64 `source`, which holds the image's media type and base64 data. An optional `transformations` field configures what the server applies to the image before the model observes it, and it may be null.